**Q: Is 16,000 tokens still enough for compaction after turning Claude Opus 5.6 up to `max` effort?**

No. The 16,000 figure is the general minimum for `max_tokens` when you use compaction, the beta feature that summarizes long conversations. Once `output_config.effort` is `xhigh` or `max`, two changes apply: set `max_tokens` to 64,000 or higher, and stream the response.

Effort is the main control over how much Claude Opus 5.6 thinks, and thinking counts toward `max_tokens` even when it isn't returned to you.

Apply the 64,000 limit to the request that asks for the summary if you compact on demand. If you compact at a token threshold, apply it to every request that turns compaction on, since a lower limit there can cut off or drop the summary without an error.